Rust code that calls Claude may need a streamed request but want the same `Message` object it would get from `client.messages().create()`. The Anthropic Rust SDK covers this in two steps. First the Messages API stream is opened, and then its events are collected into the full `Message`. The method for the first step is `.create_stream()`, and the one for the second is `.accumulate()`.